An analytics lead at a property developer has spent months refining how her team cleans site data and scores candidate locations. The steps encode rules particular to her company. She wants colleagues to get those results through Claude without explaining the whole method again in every request.

CARTO's listing in the Claude marketplace describes a way to do this with the CARTO MCP Server. Teams can publish CARTO Workflows as tools. Once a workflow is published, Claude can run it, so the data preparation and analysis it performs follow processes the team defined around its own data and business logic. In her case, she would build the cleaning and scoring steps as a CARTO Workflow and publish it as a tool. A colleague could then ask Claude to run that workflow, and the team's own rules would shape the output.